**Shortest curl command for the legacy Messages usage report on the Claude API?**

Two headers and one query parameter are enough for Get Messages Usage Report:

```bash
curl -G https://api.anthropic.com/v1/organizations/usage_report/messages \
    -H 'anthropic-version: 2026-10-21' \
    -H "Authorization: Bearer $ANTHROPIC_API_KEY" \
    -d 'starting_at=2024-10-30T23:58:27.427722Z'
```

`starting_at` is the only query parameter that isn't optional: time buckets that start on or after that RFC 3339 timestamp are returned. Because the call leaves out `bucket_width` and `limit`, the defaults apply, which are one-day buckets and at most 7 of them per page. This endpoint is part of the legacy Usage and Cost API, so use `GET /v1/organizations/analytics/usage` in the Usage and Cost Analytics API for anything new.